**Q: How can a Claude Code hook tell me something? Ideally I'd like a text message in some cases and a bell or desktop popup in others.**

Two fields that a hook can return cover these needs:

- `systemMessage` shows the user a message. Some events discard this field or deliver it elsewhere, so check how the event you're hooking treats it.
- `terminalSequence` triggers a desktop notification, sets a window title, or rings the bell.

Use these rather than writing to the terminal yourself. On macOS and Linux, command hooks run in their own session without a controlling terminal, so neither the hook nor its child processes can open `/dev/tty` or send escape sequences directly to the Claude Code interface.